If the `socat` binary that Claude Code's sandbox proxy should use is installed somewhere outside `PATH`, an organization points to it with `sandbox.socatPath`, a key restricted to managed settings. Supplying your own ripgrep binary for use inside the Bash sandbox is handled by `sandbox.ripgrep`, which is allowed in the user file `~/.claude/settings.json` as well as in managed settings. Project and local settings files are outside the scope of both keys.